A consultant who advises life sciences clients has three recurring chores: opening content that his firm subscribes to, working through long and complicated guidance documents, and keeping up when the rules change. He already works in Claude and would like to stop switching tools for each chore.

Cortellis Regulatory Intelligence, Insira's connector in the Claude marketplace on claude.com, covers all three. Its listing says that users can access subscribed and licensed content, navigate complex guidances, and track regulatory changes, and that they do so directly within Claude.

This works because the connector, also called the Cortellis Regulatory MCP, connects Claude to Insira's global regulatory content. The wording on access matters for his firm: the listing speaks of content that is subscribed and licensed. He would ask about a guidance or a regulatory change in natural language.